# Testing recipe: keep the container environment in one pure Python function

An orchestrator for self-hosted Claude Managed Agents sessions has one piece of logic that is easy to get wrong and easy to test: turning a work item (a claimed queue entry) into environment variables for a fresh container. Isolating it makes the rules checkable.

```python
import os

def container_env(work):
    if work.data.type != "session":
        return None
    env = {
        "ANTHROPIC_SESSION_ID": work.data.id,
        "ANTHROPIC_WORK_ID": work.id,
        "ANTHROPIC_ENVIRONMENT_ID": work.environment_id,
        "ANTHROPIC_WORK_SECRET": work.secret,
    }
    if "ANTHROPIC_BASE_URL" in os.environ:
        env["ANTHROPIC_BASE_URL"] = os.environ["ANTHROPIC_BASE_URL"]
    return env

async def orchestrate(client, environment_id, environment_key):
    async for work in client.beta.environments.work.poller(
        environment_id=environment_id,
        environment_key=environment_key,
        auto_stop=False,
    ):
        env = container_env(work)
        if env is not None:
            await launch(env)  # your own container launcher
```

The poller also accepts `drain`, `block_ms` and `reclaim_older_than_ms`.

Four assertions are worth writing against `container_env`:

1. **IDs land in the right place.** Give `work.id` and `work.data.id` different fake values. The nested one must become the session ID and the top-level one the work ID. The environment ID is taken from `work.environment_id`, and the base URL is passed along unmodified.
2. **Non-session items produce nothing.** This filter is your job because you dispatch containers yourself. Code that delegates to `handle_item` gets the check for free.
3. **The secret is present.** `work.secret` is the session-scoped credential that the worker in the container uses, memory stores included. Each result goes to one session's sandbox only, and the dictionary should never be logged.
4. **The environment key is absent.** The function never receives `environment_key`. That value is for the orchestrator's poller, and `ANTHROPIC_ENVIRONMENT_KEY` must not appear in the result.